**Is `-listen` really the only option the login tool for self-hosted Claude Managed Agents has? That's the one everybody mentions.**

There are others, and the command lists them itself. Add `-h` to the `login` command, run from the top of the extracted archive:

```bash
./cma-server-admin login -h
```

The `-listen` flag gets the attention because some identity providers make it necessary. Developers add `-listen localhost:0` when the login application is in Microsoft Entra ID with the redirect URI `http://localhost/callback`. They add a value such as `-listen 127.0.0.1:8123` when the provider requires a fixed port, as in `http://127.0.0.1:8123/callback`. For anything beyond that flag, read the `-h` output.